**Decision guide: limiting what Claude carries between conversations**

The Claude apps carry context forward through chat search (Claude looks through past chats on request) and memory (what Claude remembers from chats). Five controls limit them, each with a different reach.

**One conversation should never turn up in a search.** Use an incognito chat, available on Free, Pro, Max, Ultra, Team, and Enterprise. Start a new chat outside of a project and click the ghost icon in the upper right corner. The chat is temporary and isn't saved to history. On Team and Enterprise accounts, it still appears in standard data exports and follows the organization's retention policies.

**One chat or Cowork task should neither use nor add to memory.** Open a new chat, click the "+" menu, and turn off "Memory." This works on the web, Claude Desktop, and the latest Claude Mobile version. Other chats and tasks are unaffected, and the choice is locked once the task starts.

**Claude should stop searching old chats altogether.** Switch off Search and reference chats in Settings > Your Claude (Settings > Memory in the older layout). This also blocks searches by Claude Duet, the research preview for Pro, Max, and Ultra.

**Memory should stop for a while but survive.** Choose Pause memory when disabling the Generate memory from chats toggle. Existing memory, including sensitive topics if enabled, is kept but unused, and nothing new is saved. Conversations from the paused period aren't added afterward. Unpausing turns on both memory and sensitive topics memory.

**Memory should be erased.** Choose Reset memory from the same toggle. It permanently deletes every memory, project memories included, with no undo after clicking "Reset memory." Turning memory on again starts from scratch.